What server-side compaction does can be stated in three parts. It acts on the earlier parts of a conversation, it summarizes them automatically, and the work happens on the server. The result is that a Claude API conversation can continue past the context window limit, the cap on how much text the model can reference at once. Compaction is in beta, and the supported models are Claude 4.6 and later along with Claude Mythos Preview.